**What a second pass adds to working code**

Elise mentors junior developers and doubts that an automated critique can add anything once code already works. She would like a worked case to examine.

The Claude Cookbook's evaluator-optimizer recipe (December 2024), where one LLM call generates and another evaluates, uses an iterative coding loop in Python as its example:

```python
task = """
<user input>
Implement a Stack with:
1. push(x)
2. pop()
3. getMin()
All operations should be O(1).
</user input>
"""
```

In the run published with the recipe, the first attempt was a `MinStack` class with a second stack tracking minimums. The evaluator called the core algorithm correct and efficient but rated it NEEDS_IMPROVEMENT, citing error handling, type hints, missing docstrings and no handling of invalid input types. The second generation added `IndexError` exceptions for an empty stack, `List[int]` type hints, docstrings, and an `isinstance(x, int)` check that raises `TypeError`.